Values of 0.44, 0.42 and 0.33, for Top7, brolucizumab and an anti-EGFR adnectin, were the highest ipSAE interface-confidence scores given to presumed PD-L1 non-binders in one back-test, and all came from Protenix. Averaged with the two ESMFold2 configurations they fell to 0.24, 0.15 and 0.22. The anti-HER2 DARPin H10-2-G averaged 0.16, and every other presumed non-binder averaged no more than 0.06. These results come from the back-test of the Binder Gauntlet screen.